**Connection failure between a runner and the self-hosted Agent Proxy**

A connection failure is one of the reasons that a Claude Code runner can give when it fails a session because it couldn't reach the self-hosted Agent Proxy. It calls for three checks:

* The proxy is running.
* This runner resolves the proxy's host name.
* This runner reaches the proxy's port.

The last two checks apply to the specific runner that reported the failure.